**Is it silly to literally say "use parallel tool calls" in the message?**

Three cities, one weather tool, Claude API. I've been hinting with words like "together". Can I just name the behavior outright in the user turn?

**Answer:** You can, and being explicit is a recommended way to encourage it. A user message may request parallel tool use directly:

```text
Please use parallel tool calls to get the weather for Paris, London, and Tokyo at the same time.
```

Parallel tool use means that Claude returns several `tool_use` blocks in a single assistant turn. Targeted prompting makes that more likely on all Claude models. When the calls come back, return one `tool_result` for each `tool_use` block, all in the next user message, matched by `tool_use_id`.